**`download_started` browser state change (Claude Messages API)**

`download_started` is one of the entry types in `state_changes`, the array on a `browser_state` block in `tool_result` content. It reports a file download that started during the browser toolset call. Two fields accompany the `type`. `download_id` is an identifier assigned by the caller, 1 to 4096 characters long, that stays stable across the state changes reporting that download. `url` is the final post-redirect URL the download was served from.

```json
{
  "type": "download_started",
  "download_id": "dl_001",
  "url": "https://files.example.com/report.csv"
}
```